A shipbuilding group runs Claude Enterprise with a parent organization and four child organizations, one per yard. Its analyst currently collects four spreadsheets by email and adds them up, and a developer is asked to replace that with a single pull.

An Admin API key won't be the answer. Claude Enterprise parent organizations don't appear in Claude Console and carry no Admin API keys, which leaves the Analytics API key as their only path to usage and cost data. The legacy Usage and Cost API isn't available to Claude Enterprise at all.

If the group has Centralized Management, the developer can use an API key with the `read:analytics` scope, created at the parent organization level. Through the Usage and Cost Analytics API, which is in beta, that key reads usage and cost across the parent's child organizations in one report.